**Keeping channels away from a Claude Tag credential until it is narrowed**

A custom connector added from Claude Tag's **Claude's connectors** tab for a host new to that tab is on in every workspace and channel once saved. An admin who wants the credential narrowed before any channel can reach it should instead put the connector in a new bundle. The connector's row under **What's in it** has a menu with **Edit** for narrowing. Adding the places where the bundle applies comes as the final step.